Every other choice in a Claude Enterprise rollout is made inside an organization, the boundary that holds members, groups, settings, and data. For that reason a company settles the count early: does it run a single organization or several? The question belongs to the decision named Structure & Identity, which comes first among the rollout's five decisions.